**Bit confused here: what does clicking "Link profile" in the Verification Portal actually grant?**

On its own, no approval at all. Selecting **Link profile** in Anthropic's Verification Portal connects the Claude Platform user profile that you created to the end customer's own Anthropic organization. Approval belongs to that organization, which applies to programs in the portal. Once the connection exists, whichever programs the organization is approved for apply to requests that carry that user profile's ID, which you send on every request you make for that customer. An organization with no approvals gains nothing from the link alone. One exception exists: Cyber Verification Program access levels don't carry over through linking. The end customer has to turn those on for each linked user profile on the program's page in the portal.